So that a contributor's time isn't wasted, any significant work should be discussed in an issue before a pull request is sent. Two other checks belong to the same stage: building on the most recent code in the *main* branch, and reviewing open as well as recently merged pull requests to see whether the problem has been handled already. All three are preconditions in the contributing guidelines for the Bedrock edition of Anthropic's Prompt Engineering Interactive Tutorial.